**Test connection in Inference hooks: what it sends and reports**

**Test connection** is a control in the endpoint dialog box of Claude Enterprise Inference hooks. It sends a synthetic test prompt to the AI security server, using the URL and headers currently in the form instead of the saved values, so stored header values must be re-entered first. A successful result states whether the server answered allow or deny, which exposes a deny-everything default before enforcement starts. The result also gives the round-trip time that Anthropic measured for that one request, on a new connection and including the connection handshake.